# Incident review: the alert that never fired

**Summary.** A programming help desk built on the Claude Python SDK used client-side fallback, the beta SDK middleware that retries a refused request on other models. The team wanted an alert whenever no model would answer. It placed that alert in an `except` clause around the call below, and the alert stayed silent while users received refusals.

```python
from anthropic import Anthropic, BetaFallbackState, BetaRefusalFallbackMiddleware

client = Anthropic(
    middleware=[BetaRefusalFallbackMiddleware([{"model": "claude-opus-4-8"}])],
)
state = BetaFallbackState()

with state:
    response = client.beta.messages.create(
        model="claude-opus-5-5",
        max_tokens=1024,
        messages=[{"role": "user", "content": "How do I prevent buffer overflows in C?"}],
    )
```

**What was set up correctly.** `BetaRefusalFallbackMiddleware` sat in the constructor's `middleware` list and received a list of dicts naming the fallback, `claude-opus-4-8`. The primary model, `claude-opus-5-5`, stayed in the `model` argument of `client.beta.messages.create(...)`. The `BetaFallbackState`, which records the model that took over in a conversation, was imported from `anthropic` and entered with `with state:`. That is the Python form: the state is a context manager and not a request argument.

**Cause.** The middleware forwards the original request down the list until a model answers or the list ends. Reaching the end raises no error. The SDK returns the final refusal as the response, so the `except` clause had nothing to catch.

**Billing check.** Reviewers asked whether retrying cached conversations had produced duplicate cache writes. The middleware redeems fallback credit on the developer's behalf, so a cached conversation isn't billed as a second cache write. Each retry is still a separate request at the fallback model's prices.

**Fix.** The alert moved to a check of the stop reason on the returned `response`.